**Q: Where are the per-tool controls for Google Drive in Claude, and what do the options do?**

Go to your connectors at claude.ai/customize/connectors/yours, select **Google Drive**, and find **Tool permissions**. The options work like this:

* **Needs approval** is where every tool that makes changes starts.
* **Always allow** lets Claude use the tool without asking, and it stays that way until you select **Needs approval** again.
* **Blocked** turns the tool off.

**Needs approval** doesn't always produce a prompt: when a conversation's **Permission mode** is **Auto**, Claude can use such a tool without asking unless an automated check flags the action as risky. On Team and Enterprise plans, an Owner or Primary Owner can limit these choices, and Claude can still ask before a change even at **Always allow**.